**Q: Some plugins ship their MCP server as an `.mcpb` or `.dxt` file. How do I keep Claude Desktop on 3P from launching those? Our devices are on mixed versions.**

On Claude Desktop on third-party (3P) 20.10192.0 or later, either of two settings keeps the app from starting them:

- `isDesktopExtensionEnabled` set explicitly to `false`. Leaving it unset isn't enough.
- `isDesktopExtensionSignatureRequired` set to `true`. Despite the name, it stops signed files in plugins too.

Both apply to your organization's own plugins as well, so expect those bundled servers to stop too.

Before 20.10192.0, neither key stops a plugin's `.mcpb` or `.dxt` files. For devices on those older versions, use `isLocalDevMcpEnabled` or `allowedPluginMcpServers` instead.